# How to work on a branch or pull request in isolation with Claude Code

A git worktree is a separate checkout of the same repository. The Claude Code CLI can create one when it starts, so Claude's work stays apart from your main checkout.

**1. Start in a worktree.** Pass `--worktree`, or its short form `-w`, with a name:

```bash
claude -w feature-auth
```

Claude starts in `<repo>/.claude/worktrees/<name>`, here ending in `feature-auth`. Omit the name and Claude Code generates one.

**2. Branch from an existing pull request instead.** The same flag accepts `#<number>`, a GitHub pull request URL, or a GitLab merge request URL. Claude Code fetches that PR or MR from `origin` and branches the worktree from it.

**3. Give the worktree a tmux session.**

```bash
claude -w feature-auth --tmux
```

`--tmux` requires `--worktree`. When iTerm2 native panes are available it uses them; write `--tmux=classic` if you want traditional tmux.

**4. Choose how teammates display, if you use an agent team.** That is the job of a different flag, `--teammate-mode`. Its values are `in-process` (the default), `auto`, `tmux`, and `iterm2`, and it overrides the `teammateMode` setting for this session:

```bash
claude --teammate-mode auto
```

**5. Come back later.** `--resume` (short form `-r`) reopens a specific session by ID or name, as in `claude --resume auth-refactor`, or shows an interactive picker so that you can choose one. It also accepts the absolute path to a session's `.jsonl` transcript file in place of an ID. To pick up a cloud session in your local terminal, run `claude --teleport`.